**My eval is finished. Where should it live so I don't lose track of it?**

Save it with the skill it checks. An eval is the reusable list of attributes and passing conditions that tells you whether the skill did a good job. Claude Academy's AI Fluency for Scientists (beta) course has you send this prompt in the same chat where you ran and graded the skill:

```text
Add the final eval to the end of my [name of your skill] skill, under the heading "How to check the result." Then show me the instructions.
```

The prompt asks Claude to place the eval at the end of the skill and then display the instructions for you.